**Having Claude start and test a web server**

If you want Claude to check a web server in a browser, the route depends on where you work. From the Claude Code CLI or VS Code, the Claude Code Chrome extension can be used to assemble a comparable setup. The alternative comes with the capability already bundled, launching web servers automatically and testing them in its own built-in browser. That product is the Claude Desktop app.